**I've handed my details to sites before and then been buried in ads. If I verify my identity on Claude, who else gets to see that information?**

Your verification data stays among three parties: you, Anthropic, and Anthropic's fraud prevention partners. It is never shared with third parties for marketing, advertising, or any purpose unrelated to verification and compliance, so the information you give for identity verification on Claude isn't passed to advertisers.

There is one exception. Anthropic may share the data where it is legally required to respond to valid legal processes.